The reg-gap-analysis skill, found in the ai-governance-legal plugin of Anthropic's claude-for-legal repository, instructs Claude to write its dated document even when the analysis concludes "no gaps, we're compliant." The skill gives two reasons. The document is useful evidence that the team looked at the regulation, and it is a useful baseline when the regulation is amended.